**Q: My web front end renders the choices from the AskUserQuestion tool. Can the option previews come as HTML? I'm using the Claude Agent SDK for TypeScript.**

They can. Version 0.2.69 of the Claude Agent SDK for TypeScript added the `toolConfig.askUserQuestion.previewFormat` option, which configures the content format of the `preview` field on AskUserQuestion tool options. It accepts two values, `'markdown'` or `'html'`. For HTML, set it among your options like this:

```typescript
toolConfig: {
  askUserQuestion: { previewFormat: 'html' }
}
```

That release also exposed the `preview` field and the `annotations` output in the public SDK types, so TypeScript code on 0.2.69 or later can reference them directly.